Before calling a `/v1/compliance/*` endpoint with a key, look at how the key begins, since the prefix tells whether the Compliance API accepts that type. `sk-ant-api01-...` marks a Compliance Access Key and `sk-ant-admin01-...` marks an Admin API key, and both types are used with the Compliance API. A key starting with `sk-ant-api03-...` won't work there: it is the regular Claude API key, meant for calls to Claude models.